Spring semester is ending on a language-exchange platform, and the team has prepared a new runtime setup for autumn. A few learners are still partway through lessons with the agent on the spring setup. The team wants that setup frozen without cutting anyone off.

Archiving is the matching operation in Claude Managed Agents. An environment is the setup that sessions (individual agent runs) reference through `environment_id:`. Once archived, it is read-only, and its existing sessions continue. The Ruby SDK call takes the environment's ID:

```ruby
client.beta.environments.archive(environment.id)
```

Deletion is not an option for the spring setup yet. `client.beta.environments.delete(environment.id)` is allowed only when no sessions reference the environment, and the unfinished lessons do. For autumn lessons, the app passes the new environment's ID to `client.beta.sessions.create`.